Reflect is the part of Claude's settings that gives a user a recap of their time with Claude. It sits at Settings > Wellbeing > Reflect, and the recap comes once a month. The Claude changelog described this location on July 9, 2026, when it announced the recap as a beta feature.